**A provisioning script with one step missing**

A hotel chain's developer automates the setup of new machines for a housekeeping-roster agent. The script installs Python, sets the environment variables and launches the process under a dedicated user account. A colleague asks who creates the folder that the code points to.

Nobody does yet, and the script has to. A self-hosted worker in Claude Managed Agents (beta) has a working directory, which must exist before the worker starts. In the Python SDK it is the `workdir` argument of `EnvironmentWorker`:

```python
worker = EnvironmentWorker(
    client,
    environment_id=environment_id,
    environment_key=environment_key,
    workdir="/workspace",
)
```

On each new host, the script should create `/workspace` and give the worker's user write access, then launch the worker. Creating the folder under another account isn't sufficient unless the dedicated user can write there. macOS is an exception for this path: its read-only root volume calls for `~/workspace`, passed as a full path.